**Q: What happens if my request to the Zoom plugin could go either way, REST API or MCP?**

The plugin's instructions call for a question before any execution. In the partner-built Zoom plugin for Claude (anthropics/knowledge-work-plugins), the `zoom-general` routing skill says that when a prompt matches the API and MCP paths with similar confidence, Claude should ask one short clarifier:

`Do you want deterministic REST API automation, AI-agent MCP tooling, or a hybrid of both?`

Your reply sets the route. A REST answer goes to `zoom-rest-api`, an MCP answer goes to `zoom-mcp`, and a hybrid answer goes to `zoom-rest-api + zoom-mcp`.